**Is there a way to control how often Claude Desktop checks its managed configuration again?**

Yes, through `configRecheckIntervalMinutes`, an integer key for the configuration re-check interval, expressed in minutes as its name indicates. It first shipped in Claude Desktop v1.46388.1 on 2026-09-04. For plist or registry deployment through MDM (device management), use that flat key name. In the JSON shape used for local-file or bootstrap remote configuration, put it in the `lifecycle` object, where `relaunchEnforcementHours` also moved in that release. The placeholder below stands for your integer:

```json
{
  "lifecycle": {
    "configRecheckIntervalMinutes": "<integer>"
  }
}
```